**Design note: a message store fed by the Compliance API**

This note covers a store that copies claude.ai chats for a Claude Enterprise organization from `GET /v1/compliance/apps/chats/{chat_id}/messages`, the Get chat messages endpoint, using a Compliance Access Key with `read:compliance_user_data`.

**Fetch options.** The fetcher exposes the endpoint's range filters directly. Callers may bound either `created_at` or `updated_at`, using the forms `.gt`, `.gte`, `.lt` and `.lte`, as in `updated_at.gte`. They may also set `order` to `asc` or `desc`.

**File records.** The schema follows the fields in Anthropic's example response. Entries in `files` (attachments from the user, plus files Claude may give from a session in the cloud) show `id`, `filename`, `mime_type`, `size_bytes`, `md5` and `created_at`. Entries in `generated_files` (files created through tool use) show the same fields without `created_at`, so that column is optional. Another column keeps the name of the array each row came from, because that origin, not the ID's opening characters, determines which content or metadata endpoint to call.

**Artifact records.** Artifacts are versioned documents such as code or Markdown. The table stores `id`, `version_id`, `title` and `artifact_type`, with one row per version, because later assistant turns can revise a document under an unchanged `id`.

**Code artifact records.** Code artifacts, with `cart_` IDs, are loaded separately from List code artifacts. Their table has no chat reference, as that endpoint does not name the originating chat and the messages' `artifacts` arrays omit them.